Devon, a junior front-end developer at a recruiting agency, has dropped the Zoom dialer into a page and immediately sent it his configuration. He isn't sure he did the steps in the right order.

The Zoom plugin for Claude, partner-built and published in Anthropic's knowledge-work-plugins GitHub repository, covers this in the Initialize UI stage of its phone skill's Zoom Phone lifecycle. The stage concerns Smart Embed, the Zoom Phone iframe placed inside a web app, and its sequence is:

1. Load the Smart Embed iframe or script.
2. Wait for `onZoomPhoneIframeApiReady`.
3. Send `zp-init-config` and register event handlers.

Devon skipped the second step. He should move his `zp-init-config` message and his handler registration so that both happen after `onZoomPhoneIframeApiReady`.